**Typing spaces while voice dictation is on**

A person typing "fix the login bug" in the Claude Code CLI can press `Space` between words without starting the microphone, even though `Space` is also the default dictation key. A new recording begins from a tap when nothing is in the prompt input yet. That empty-prompt rule is how tap mode, enabled with `/voice tap`, keeps dictation apart from normal typing. Adding to unedited words left by a recording that ended by itself is handled separately, as a resume.